**We deploy with Argo CD and didn't name our install `mcp-tunnel`. Which upgrade instructions apply to us?**

Use the Helm instructions with your own install name. For Claude Enterprise MCP tunnel upgrades, Argo CD and `kubectl apply` installs, Kustomize included, follow the Helm instructions wherever the tool has none of its own. Helm commands are written with `values.yaml` and the name `mcp-tunnel`. An install that uses another name substitutes it for `mcp-tunnel` in every step and command, including those on linked pages. Docker Compose has its own convention: its commands run in the install's deployment directory. These defaults hold unless a particular step says otherwise.